# Developer Q&A: Claude Code and Cowork when your company moves to Claude Desktop on 3P

Claude Desktop on 3P is the Claude desktop app with inference routed through a provider your organization configures, replacing Claude Enterprise.

**Do I have to import my Claude Code CLI setup?**
No. Your own Claude Code CLI settings, memory, and local sessions are already on your computer, so leave them in place. Organization-managed settings and skills synced from claude.ai are an exception and work differently.

**What happens to the Cowork and Claude Code sessions on my machine?**
The import wizard has a Cowork & Code step for them. It copies them rather than moving them, and you decide how far back to go. If your admin limits import to specific organizations, the step isn't offered.

**And sessions that run in the cloud?**
The wizard imports only sessions on the computer. Finish or download cloud work before the cutoff date, the last day your organization lets you access work in claude.ai.

**Can I keep Claude Enterprise on the same laptop during the transition?**
Yes. Claude Desktop on 3P stores its application data in a separate directory, so both can run side by side. Be aware that a few folders are common to both, such as `~/Claude/` and `~/.claude/`.

**Where will I find what Claude produces?**
Artifacts and the results of scheduled tasks go to `~/Claude/` in your home directory. When Claude creates files in a project during a Cowork session, they are saved in the project's folders.